"By reference" and "by value" name the two ways a tool becomes available mid-conversation under the Claude API beta `inline-tools-2026-09-15`. By reference suits a tool known when the first request is built: it is declared in `tools` with `defer_loading: true` and shown later. By value suits a tool that is new or whose definition changed: the full definition is written in an appended `role: "system"` message. During the beta, the computer use and browser use tools cannot be defined in a message, so they are declared in `tools` and added by reference.